**Silencing outdated widget copies**

Electing the newest copy of an MCP App widget matters only when the losing copies really stop communicating with Claude. The remedy is an early return, `if (superseded) return;`, where `superseded` is true once a newer sibling is known. It also belongs in the button handler that leads to such communication. With the `@modelcontextprotocol/ext-apps` TypeScript SDK, the calls that must all sit behind this check are `app.updateModelContext` and `app.sendMessage`.

```ts
addButton.onclick = () => {
  if (superseded) return;
  items.push(pickRandomItem()); // the widget's own helper
  render();
  updateModelContext(); // wrapper that repeats the check before app.updateModelContext
};
```